**The "Review code" button in Claude Code on desktop**

"Review code" is a button that Anthropic added to Claude Code on desktop on February 20, 2026. Pressing it has Claude examine the user's local diffs, meaning the code changes still on the user's machine, and leave comments directly in the desktop diff view. Those inline comments highlight bugs, make suggestions and point out potential issues. Anthropic describes the result as a second set of eyes that catches obvious issues before a push. The user can then ask Claude to address the comments and make changes.